**Q: Our developers installed an internal extension in Claude Desktop from a file. I uploaded that exact same .mcpb as a custom extension and allowlisted it, so their copies should reactivate on their own, right?**

They won't. Under the desktop extension allowlist on Team and Enterprise plans, an extension that a user installed from a file stays turned off, even when an Owner uploads the same file as a custom extension. Only extensions installed from the in-app registry turn back on automatically after being added to the allowlist. Tell each developer to install the allowlisted copy from the registry in Claude Desktop. Reinstalling from the file isn't an alternative, because users can no longer drag or click to install MCP Bundles (`.mcpb` files) once the allowlist is on.